A **domain routing rule** in Claude for Government maps an email domain to an organization, and it applies to the tenant administrator as well. If the rule covers the administrator's own address, it places the administrator in that organization as a User at their next sign-in. Tenant administration is not lost through this placement; the administrator keeps it.